Security sign-offs at a news publisher normally change a few times a month. Its security engineer wants an alert if one account in the Claude organization suddenly works through a long run of them in an afternoon.

A burst rule over Security posture activities from the Compliance API Activity Feed does this. It runs in the security information and event management (SIEM) system that stores the activities, and it groups attestation changes by organization and person:

```sql
type == "org_security_control_attestation_updated"
AND actor.type == "user_actor"
| group by organization_uuid, actor.user_id over a sliding 1 hour of created_at
| where count(distinct id) >= 10
```

The query is pseudocode. Both the threshold of 10 and the 1-hour window are examples, and the engineer chooses real values from the publisher's own activity, so that the alert means more changes than is usual there.